A Linked billing test user (Claude Platform OAuth, beta) links an organization in which they hold the Admin or Billing role. Until the app is live, the organization that owns the app qualifies. One exception concerns owners that Anthropic has limited to billing customers: their link to the owning organization works only while the app's status is **Testing**. Once such an app is published, requests billed through that link get `linked_billing_required`.